Every round of eval tuning on a Claude-powered gardening advice app ends the same way. The analysis step names one big problem, the developer fixes it, and the single missed cases about orchids, compost bins, frost cloth and raised beds stay on the failure list untouched.

This follows from how the analyzer works in the hill-climbing workflow for Claude apps (`/claude-api hillclimb`), the loop of running an eval, reading failures, changing something and rerunning. Each round, the analyzer looks for the "single behavior that most often costs the grade." That ordering is worst-bucket-first, so a long tail of small buckets, each costing one or two cases, never reaches the top of its list.

The tail becomes visible when the loop stalls and a fresh analyzer subagent spends a round sorting every remaining train-split failure by root cause. If those small buckets have no coverage, a breadth pass addresses them together.